A QA engineer at a language-learning company is filling in a test matrix. The tutor app generates long listening exercises in the background while Claude keeps talking with the student, and she needs to know which Opus, Sonnet and Haiku models belong in the matrix.

The app relies on async tools on the Messages API, where a slow custom tool call is answered first with `status: "running"` and later with its outcome. Support starts with Claude Opus 4.8 and covers newer models. In these three families the IDs are:

- Opus: `claude-opus-4-8`, `claude-opus-5`, `claude-opus-5-5`, `claude-opus-5-6`
- Sonnet: `claude-sonnet-5`, `claude-sonnet-5-5`, `claude-sonnet-5-6`
- Haiku: `claude-haiku-5-5`

An older model fits only as a negative test: a request with the wait tool, a running result, or a late result returns a 400 error there. For a newer model on the Claude API, she reads `capabilities.async_tools.supported` from the Models API.